**We archived a federation rule last quarter and now want it with a few tweaks. Can I just update it?**

An archived rule can't be edited. If you send `POST /v1/organizations/federation_rules/{federation_rule_id}` (the Claude API's beta Update Federation Rule endpoint) for a rule that has been archived, the request returns a 400 error. Create a new federation rule with the settings you want instead. A federation rule is the authorization rule that binds an external OIDC identity to Anthropic and mints OAuth access tokens for it. When you name the replacement, keep in mind that a rule's `name` must be unique within the organization.